A data analyst is cautious about any new real estate feed. Before she builds a model on it, she wants to know what it contains, how it is laid out, whether it is clean and how to ask it for things. The Yardi Matrix plugin for Claude, listed in the Claude marketplace, includes five data and query tools whose names point to these concerns:

- `get_dataset_summary`
- `validate_data_quality`
- `get_schema_info`
- `get_query_guidance`
- `search_data_types`

The names refer to a dataset summary, data quality, schema information, query guidance and data types. These five appear first in the plugin's tool list, ahead of the property, risk, loan, market and portfolio tools that Yardi Matrix also provides.